**Cheat sheet: one plain schema, four ways to send it to Claude**

Claude structured outputs hold a response, for example from claude-opus-5-6, to a JSON schema. The table shows how a raw schema is supplied in each tool.

| Tool | Call | How the schema is given | Where the data is read |
|---|---|---|---|
| cURL | `https://api.anthropic.com/v1/messages` | JSON body | text content block |
| `ant` CLI | `ant messages create <<'YAML'` | YAML heredoc | text content block |
| Python SDK | `client.messages.create()` | dict | `json.loads()` on the text block |
| TypeScript SDK | `client.messages.parse()` | `jsonSchemaOutputFormat(schema)` | `response.parsed_output` |

**The first three rows share one layout.** Only the notation changes. The `schema` value is the JSON schema object, with `type`, `properties`, `required` and `additionalProperties`. In the CLI's YAML body, the fragment reads:

```yaml
output_config:
  format:
    type: json_schema
    schema:
      type: object
      properties:
        demo_requested: {type: boolean}
      required: [demo_requested]
      additionalProperties: false
```

**TypeScript wraps the schema in a helper.** You hand over only the schema object:

```typescript
import { jsonSchemaOutputFormat } from "@anthropic-ai/sdk/helpers/json-schema";

const format = jsonSchemaOutputFormat({
  type: "object",
  properties: { demo_requested: { type: "boolean" } },
  required: ["demo_requested"],
  additionalProperties: false
} as const);
```

Pass it to `client.messages.parse()` as `output_config: { format }`. Thanks to `as const`, `parsed_output` is typed `{ demo_requested: boolean } | null`. By default the helper transforms the schema as `zodOutputFormat()` does; `{ transform: false }` as a second argument sends it unchanged. It does not validate the response.